The advice card in a personal budgeting app has room for a few short paragraphs. Its developer would like Claude to work harder on each answer but fears the text will overflow the card.

Anthropic's example comparison of effort levels speaks to that worry. Effort controls how many tokens Claude spends on a response. In the example, run on Claude Opus 5.5, the prompt asked for a recommendation in under 200 words, and the visible reply held at about 400–480 tokens from `low` through `max`, because the prompt set its length. The difference between levels was carried by thinking tokens.

For the budgeting app, the developer states a length limit in the prompt and adjusts `output_config={"effort": ...}` separately in the Claude Messages API. Results depend on the prompt and model, so a sweep over real requests, with the answers read, confirms whether the card still fits.